**Q: I'm a portfolio manager and I keep a running list of names I follow. A colleague told me the Pinegap plugin for Claude has tools for that kind of thing, three of them if I remember correctly. Did I get that right?**

You did. The Pinegap plugin in the Claude marketplace has three tools named for watchlists: watchlist-create, watchlist-list and watchlist-update. They are part of the 18 tools listed for Pinegap, an AI-powered equity research platform, and no other tool in that set has "watchlist" in its name. The remaining 15 carry names for other topics, such as stock-lookup, market-quote and company-profile.